**Why a new device may or may not ask for a sign-in before Remote Control**

Two members try Claude Code Remote Control on new devices, and only one is asked to sign in again. The one who was asked goes through the usual login, SSO included where configured, and the device is enrolled by that step. The other device may have enrolled silently: Claude Desktop and the mobile apps can do so at sign-in, and so can a browser that opens a Remote Control session minutes after sign-in. Both paths are enrollment under Trusted Devices.